Salesforce in Claude is a plugin, built by Salesforce, that brings an organization's Salesforce data and workflows into Claude. A plugin of this kind is a bundle: this one packages sales skills with the Salesforce and Slack connectors. It is a beta product, offered on all paid Claude plans to organizations that Salesforce approves through its beta sign-up, and it currently works in chat and in Claude Cowork on web and desktop.